**Diagnosing a coding agent from its transcript**

A Claude Fable 5.1 transcript points to the prompt change needed. If the model stops before the work is done, or asks permission for something already requested, prompt it to finish the whole task. A lead agent waiting on subagents should be allowed to keep working. Unrequested fixes, extensions, and surplus committed test files call for limiting changes and tests to the task. A full-file rewrite for a small change calls for targeted edits. A single tool call in each turn calls for batching independent calls.